# Code review: wiring MCP tools into a C# chat client

**Change under review.** A .NET console app connects to a Model Context Protocol (MCP) server and chats with the model `claude-haiku-5-5` through Microsoft.Extensions.AI. The first draft chatted but left the server's tools unused. In the snippets, `mcpClient` is the connected MCP client.

**Comment 1: configuration.** The key lives in .NET user secrets, so load them alongside environment variables. `Program.cs` should import `Anthropic`, `Microsoft.Extensions.AI`, `Microsoft.Extensions.Configuration`, `Microsoft.Extensions.Hosting` and `ModelContextProtocol.Client`, and then contain:

```csharp
var builder = Host.CreateApplicationBuilder(args);

builder.Configuration
    .AddEnvironmentVariables()
    .AddUserSecrets<Program>();
```

With that in place, `builder.Configuration["ANTHROPIC_API_KEY"]` supplies the key.

**Comment 2: keep the tool list.** The C# MCP SDK method `ListToolsAsync()` gives you what the connected server offers. Store the result, because it is needed again below. Printing `tool.Name` shows which tools were found.

```csharp
var tools = await mcpClient.ListToolsAsync();
foreach (var tool in tools)
{
    Console.WriteLine($"Connected to server with tools: {tool.Name}");
}
```

**Comment 3: give the tools to Claude.** The draft's `ChatOptions` had no `Tools` entry. That property is how the MCP tools reach Claude, so spread the stored list into it:

```csharp
var options = new ChatOptions
{
    MaxOutputTokens = 10000,
    Tools = [.. tools]
};
```

**Comment 4: enable automatic invocation.** Add `.UseFunctionInvocation()` to the builder chain. It configures the `IChatClient` so that a tool request from Claude is executed on the MCP server and its result is sent back to Claude.

```csharp
using var anthropicClient = new AnthropicClient(new() { ApiKey = builder.Configuration["ANTHROPIC_API_KEY"] })
    .AsIChatClient("claude-haiku-5-5")
    .AsBuilder()
    .UseFunctionInvocation()
    .Build();
```